Taking on the OpenTelemetry integration brings complexity that a team may not want when its goal is richer Claude Code usage data. Staying with the Claude Console's basic Analytics dashboard avoids that work but offers less detail. A team facing this choice has a third route that goes deeper than the dashboard and skips the OpenTelemetry complexity: querying daily aggregated metrics through the Claude Code Analytics API, part of the Admin API.